A drift checker at a news analytics firm compares a file of network entries with what Claude Platform reports, and it keeps flagging differences nobody made.

The cause is normalization. The IP allowlist Admin API (beta header `admin-ip-allowlist-2026-10-22`) rewrites each range into a standard form when storing it:

| In the firm's file | Stored on the allowlist |
| --- | --- |
| `203.0.113.5` | `203.0.113.5/32` |
| `203.0.113.5/24` | `203.0.113.0/24` |
| `2001:DB8:0:0::/48` | `2001:db8::/48` |

The checker should bring its own entries into the same form before comparing them.

The response's `ip_ranges_version` field, which identifies a list, helps as well. It is derived from the ranges alone, so two identical lists share a version. Turning the allowlist on or off leaves it the same, so the checker reads `enforcement.type` to learn that state.